**Q: I manage social accounts and ad campaigns for a few small businesses. Which platforms can Claude reach through Zapier?**

For publishing, the Zapier connector for Claude names five destinations: Facebook Pages, Instagram, LinkedIn, Pinterest and Google Business Profile. The same "Social and ads" group in its Claude marketplace listing also covers YouTube, Google Ads and Google Analytics, which it names separately from the five publishing destinations. These sit among the jobs you can do right away from chat as one-off actions. One of the suggested requests shows the style: "Post this update to our LinkedIn company page."